**Seeing or removing what is scheduled in a session**

To find out what Claude Code has scheduled in the current session, ask Claude something like `what scheduled tasks do I have?`. To remove an item, describe it, as in `cancel the deploy check job`. Plain requests like these are enough to manage session-scoped scheduled tasks. Naming the tools Claude uses underneath, such as `CronList` for listing or `CronDelete` for cancelling, works as well.